**Return types of browser driver members**

Members of a `BetaAbstractBrowserToolset20260801` subclass (beta, Python and TypeScript SDKs) are browser actions with set return types:

| Member | Returns |
| --- | --- |
| `screenshot`, `zoom` | `BetaScreenshotResult` |
| `navigate` | `BetaBrowserNavigateResult` |
| `new_tab`, `switch_tab` | A tab entry |
| `list_tabs` | A list of tab entries |
| `close_tab` | Nothing |
| `read_page`, `get_page_text`, `find`, `read_console`, `read_network`, `javascript_exec` | A string |

Any member not named here returns either nothing or a single line of text.